**When the MCP peer says nothing about an extension**

Consider a client on Model Context Protocol (MCP) version `2025-11-25` that advertises `io.modelcontextprotocol/ui` and gets this back in the `initialize` response:

```json
"capabilities": {
  "tools": {}
}
```

The client should conclude that the server does not support the UI extension. The conclusion is the same when `extensions` is present but that identifier is missing from it, and it holds in both directions and on earlier versions too. What the supporting side does next is governed by graceful degradation.